An insurance brokerage has a dashboard where its legal staff compare policy wordings side by side. The notes come from several paralegals, and each writes differently: one opens with exclusions, another with definitions, a third writes long paragraphs. Lining up two documents takes almost as long as reading them.

Claude can generate structured legal summaries that follow a predetermined format. The developer behind the dashboard decides on one layout and has Claude use it for every policy document. Standardized summaries of this kind help legal professionals grasp the key points quickly. They improve readability, make it easier to compare one document with another, and aid comprehension, especially when the original is full of complex legal language or technical jargon. Needing clear, concise, standardized summaries is a key indicator for using Claude for legal summarization.